**How to gate pull requests with a smoke eval for a Claude prompt**

A smoke eval takes few enough cases from your full eval suite to finish while you wait. These steps make it stop a bad prompt edit from merging.

**1. Choose the cases and the threshold.** The threshold is the lowest passing score. In Claude Academy's example, recorded in August 2026, the fictional consultancy Meridian selects 10 of its 50 cases so that every kind of report is covered. They run on Claude Haiku 4.5 in about a minute. Meridian's threshold is 88%, which means nine of the ten cases must succeed.

**2. Send these cases as standard requests.** A merge is waiting on the score, so the smoke eval calls `client.messages.create(...)` in Python. The Batch API, called with `client.messages.batches.create(...)`, is for requests that no one waits on, such as the full suite.

**3. Add a CI workflow that runs on each pull request.** CI stands for continuous integration. Have the workflow do four tasks in this order:

- Run the eval script and save what it returns as JSON.
- Score the results against the threshold.
- Post the results as a comment on the pull request.
- Fail the check when the score is under the threshold.

Meridian builds this with GitHub Actions, but any CI system that can run your eval script is able to do the same four tasks.

**4. Make the check required.** Turn on a branch protection rule that names the smoke eval as a required check, meaning one that must pass before a pull request can merge. This rule is set on the branch and is not part of the workflow file. If you skip it, a red X is just a warning and a low score stops nothing.